# Two ways to fill the YUV planes: `LoadYUVFrame` and `RGBToYUV420`

The Windows Send Raw Video example in the partner-built Zoom plugin (anthropics/knowledge-work-plugins) has two helpers that fill `yBuffer`, `uBuffer` and `vBuffer`, the brightness plane and two color planes of a YUV420 (I420) frame for the Zoom Video SDK.

| | `LoadYUVFrame` | `RGBToYUV420` |
|---|---|---|
| Input | A raw YUV file and a frame index | A pixel buffer in memory |
| Method | Reads the planes from disk | Computes the planes with BT.601 formulas |
| Return value | `bool` | `void` |

`LoadYUVFrame` converts nothing. It opens the file through `std::ifstream` with `std::ios::binary`, moves to the wanted frame with `file.seekg(frameIndex * frameSize)`, where `frameSize` is the byte count of one frame, and reads the Y plane first, U second and V last. After the reads it returns `file.good()`.

`RGBToYUV420` calculates each value from a pixel's red, green and blue components:

```cpp
int Y = ((66 * R + 129 * G + 25 * B + 128) >> 8) + 16;
int U = ((-38 * R - 74 * G + 112 * B + 128) >> 8) + 128;
int V = ((112 * R - 94 * G - 18 * B + 128) >> 8) + 128;
```

Every pixel gets a Y value. U and V are produced at quarter resolution, only at positions with an even x and an even y, and go to index `(y / 2) * (width / 2) + (x / 2)`. At width 1280, the pixel at x = 4, y = 2 writes its color to index 642.

When colors look wrong, the example blames either an RGB/BGR order mismatch or a wrong YUV conversion and advises verifying the conversion formula. The formulas show the effect of an order mismatch: pure red gives Y = 82, but the same pixel misread as pure blue gives Y = 41.